At least a week of full-time work, if the job got done at all, was one Anthropic employee's estimate for compiling by hand a report on the issues enterprise customers had raised in the previous week. What she actually spent was a few minutes shaping the ask, after which Claude did the work in the background. The estimate is Steph Soderborg's own, published by Anthropic in August 2026, and the product she used in Slack was Claude Tag.